**Claude directory case activity types**

`claude_directory_case_created` is the Compliance API activity type recorded when a member of the organization opens a case in the Claude directory. A request for Verified status and an appeal of a directory decision are examples of such cases. `claude_directory_case_replied` is recorded when a member replies to one of the organization's open cases there. Both are values for the `activity_types[]` filter.

```
GET /v1/compliance/activities?activity_types[]=claude_directory_case_created
```